**Q: I moved the cert and key over to a new Docker Compose host for our Claude Enterprise MCP tunnel. Is that everything it needs from the original machine?**

That's half of the copy list. An added host needs four items from the first host, which is the Docker Compose host that you set up first:

- `docker-compose.yaml`
- `config/`
- `data/tls.crt`
- `data/tls.key`

After the copy, give both TLS files owner `65532` and mode `0600`. This applies to the certificate as well as the key. Then delete any transfer copy that you made while moving the files.

The connect token isn't on this list: an Owner provides one named for the added host, and you store it in `data/connect-token`.